# Design note: timing cache-invalidating changes around compaction in a Claude agent

**Context.** A long-running agent on the Claude API uses prompt caching together with compaction, which keeps the loop from carrying its full history forward. Occasionally the agent must make a change that invalidates the cache. There are three candidate moments for it.

**Evidence.** Anthropic measured these moments on long issue-triage sessions, using an earlier Claude model that does not run the prefix check. The sessions began at low effort, then switched to the default effort and added one tool.

| When both changes were made | Cost per session |
| --- | --- |
| Mid-session | $0.95 USD |
| On the request that triggered the compaction | $0.92 USD |
| On the first request after the compaction | $0.75 USD |

Accuracy stayed within run-to-run noise.

**Decision.** Hold a cache-invalidating change until the first request after the compaction. The triggering request is a poor choice because it still carries the entire conversation, which gets written to the cache again. That explains why it saved so little over a mid-session change.

**Constraint on models with the prefix check.** The tool part of this experiment does not carry over to them. In a separate Anthropic test on Claude Opus 5.5 and Claude Fable 5.2, editing `tools` or the system prompt while sending earlier thinking blocks back produced a 400 error. Waiting for the first request after a compaction at a token threshold did not prevent it. On a model that runs the check, the agent adds the tool in a message, a beta capability, where the platform supports it.